A 400 error can come back when the latest Anthropic Python SDK calls `us.anthropic.claude-opus-4-6-v1` on Amazon Bedrock, because that SDK sends API version `2026-10-21` by default and Claude models numbered 4.6 or lower don't support it there. A bearer-token script for this model therefore starts from the earlier major version:

```bash
pip install -U "anthropic[bedrock]<2"
```

The token, which stands in for AWS credentials, then goes to the `api_key` argument of `AnthropicBedrock`:

```python
from anthropic import AnthropicBedrock

client = AnthropicBedrock(api_key="your-bearer-token", aws_region="us-west-2")
reply = client.messages.create(
    model="us.anthropic.claude-opus-4-6-v1",
    max_tokens=1024,
    messages=[{"role": "user", "content": "Hello!"}],
)
```